**Q: New entity in TRES. One skill for the whole setup?**

Use `tres-onboarding` from the TRES Finance plugin for Claude Code. It orchestrates other skills to run the full new-entity pipeline in this order:

1. Wallets upload
2. Data collection commit, which triggers on-chain data collection
3. Balance validation
4. Reconciliation gaps
5. Cost basis, through `tres-cost-basis`
6. Export and import of contacts for counterparties
7. Rollup rules

One condition applies: `tres-onboarding` is meant to run only when the user explicitly asks for full onboarding. State that request directly if you want the entire sequence from wallets upload through rollup rules.